# Worked example: following one background subagent in the TypeScript Claude Agent SDK

A host runs version 0.3.302 of the TypeScript Claude Agent SDK and defines a research subagent that reads many files. This walk-through follows it from setup to finish.

**Setup.** The host wants this subagent to auto-compact sooner than the main conversation does. `AgentDefinition`, the type that describes a subagent, gained `autoCompactWindow` in 0.3.296 for that purpose. The host also logs `claude_code_version`, which the same release added to the `initialize` control response, so the CLI version is known before the first turn.

**Forks.** The host expects fork subagents (`subagent_type: "fork"`) as well. Version 0.3.302 turned them on by default in SDK sessions, as in the terminal, and kept offering `run_in_background`. Had the host wanted no forks, it would set `CLAUDE_CODE_FORK_SUBAGENT=0`.

**While it runs.** Suppose the subagent's task events carry the `task_id` "t1". Every `assistant` and `user` message it produces then has the `agent_id` "t1", because 0.3.292 added that field with a value equal to the `task_id`. The host files those messages under "t1". If the subagent is resumed later, `agent_id` stays "t1", and new messages join the same group.

**When it finishes.** Version 0.3.292 changed the order for a finishing background task. Its `task_updated` and `task_notification` come first, and `background_tasks_changed` arrives after both. The host records the outcome from the first two, then refreshes its list of background tasks when the third arrives.